The typo turned out to be small: the AWS KMS key policy at a comic book marketplace listed the Anthropic organization ID with its `org_` prefix, and adding the key on claude.ai failed. With the `org_uuid` condition corrected to the bare UUID, the administrator reaches for his notes, expecting to type everything in again.

Retyping isn't needed. After an attempt to add a customer-managed encryption key (CMEK) on claude.ai fails, the dialog box reopens with the details from the earlier try. The retry goes like this:

1. Click **Add key** again, and the earlier details appear.
2. Select the checkbox.
3. Click **Continue**.
4. Click **Add**.

Clicking **Add** runs the check on the key once more, so the cause should be fixed before the retry.